Common Room is a connector plugin listed in the Claude marketplace under the tagline "Your GTM Copilot", where GTM stands for go-to-market. According to its listing, the connector embeds complete buyer intelligence directly within Claude and lets users act on it. The page, at claude.com/marketplace/plugins/common-room-connector, carries an "Add to Claude" button alongside the description and a list of the connector's tools.